Because an earnings update is a fast-turnaround report, its charts are meant to be kept simple and clear. They show progression from quarter to quarter and draw attention to what changed, namely beat/miss results and revised estimates. The target count is 8-12 charts, all centered on quarterly trends and new information. Anthropic's earnings-reviewer plugin sets these expectations in Step 12 of its earnings-analysis skill, the chart generation step of the workflow.